The setup component and the renewal job are both absent from a Claude Enterprise MCP tunnel deployment that uses "Your own server certificate". With that option, you create a dedicated certificate authority (CA) and issue the certificate for the stack's proxy (`mcp-proxy`) yourself, which keeps the CA key out of the deployment. The cost is upkeep. Since no job renews the server certificate, you track its expiry and renew it before that date arrives. This option is also the one that `kubectl apply` and Kustomize installs need.